**What earns a nit and what is not a break**

A new default that makes each resource plan a single update is mild, and so is removing `UseStateForUnknown` from a computed attribute; a reviewer should still leave a nit on either instead of staying quiet. Edits limited to message wording, debug logs, tests, CI, `examples/`, `tools/`, `scripts/` or `docs/` aren't breaking at all, with `docs/` being the output that `scripts/generate-docs` renders from the schema descriptions. The Anthropic Terraform provider draws these lines in its REVIEW.md.